A platform engineer at a logistics company has retired one of the team's projects and wants an automated login rule to stop covering that project's workspace. In the Claude API beta reference, the endpoint for this is Remove Federation Rule Workspace. The path takes both the federation rule's ID and the workspace's ID:

```
DELETE /v1/organizations/federation_rules/{federation_rule_id}/workspaces/{workspace_id}
```

Her usual Admin API key will not work here, because this endpoint does not accept Admin API keys. It requires an OAuth access token carrying the `org:admin` scope. She can get one in either of two ways: by running the command below, or through a workload identity federation (WIF) rule.

```
ant auth login --scope org:admin
```

With that token, she fills in the two IDs and sends the `DELETE` request.